**Create requests accept the full range of async results**

A create request, the message thread request marked `"thread": {"type": "create"}` on the Claude Messages API (beta header `message-threads-2026-08-12`), is as permissive about async tool results as an ordinary request. Any result that a request without `thread` accepts, a create request accepts as well. Continue requests carry no such guarantee and can return a 404 `thread_not_found` for a result, which makes the create request the place to resend it.